Claude Sonnet 5 and Claude Sonnet 5.6 carry identical base prices. The table sets the legacy model beside the current lineup, in dollars per million tokens (MTok):

| Model | Input | Output |
| :---- | :---- | :---- |
| Claude Fable 5.2 | $8 | $40 |
| Claude Opus 5.6 | $4 | $20 |
| Claude Sonnet 5.6 | $2 | $10 |
| Claude Sonnet 5 | $2 | $10 |
| Claude Haiku 5.5 | From $0.10 | From $0.50 |